Querying a single endpoint family of Anthropic's Compliance API can miss part of an organization's Cowork activity. On-machine use under a Claude Enterprise sign-in comes from the local session endpoints. Cloud-run Cowork sessions come from the other family, which also returns, with beta coverage, Slack-started Claude Tag sessions and sessions in the new projects experience. That second family is the remote session endpoints.